If an agent in Claude Managed Agents needs only shell and file tools (`bash`, `glob`, `grep`, `read`, `write`, `edit`), a self-hosted environment can be served straight from the command line. That set of six cannot be extended there, and custom tools belong on the SDK's `EnvironmentWorker` path. For the built-in set, the `ant` CLI's beta worker command is enough:

```sh
export ANTHROPIC_ENVIRONMENT_KEY=sk-ant-oat01-...
ant beta:worker poll --environment-id env_... --workdir /workspace
```